# Pull request: weekly topic digests with search and fetch

**Summary.** This change adds a Python job that asks `claude-opus-5-6` for a cited digest of one topic. It uses the Claude Messages API with web search, which finds pages, and web fetch, which retrieves their full content.

```python
client = anthropic.Anthropic()

response = client.messages.create(
    model="claude-opus-5-6",
    max_tokens=4096,
    messages=[{"role": "user", "content": "Find recent articles on battery recycling and analyze the best one"}],
    tools=[
        {"type": "web_search_20250305", "name": "web_search", "max_uses": 3},
        {"type": "web_fetch_20250910", "name": "web_fetch", "max_uses": 5, "citations": {"enabled": True}},
    ],
)
```

**Logging.** The job stores each response's `usage` object. The field `web_fetch_requests` under `server_tool_use` tells us how many fetches ran. A one-fetch response looks like this:

```json
"usage": {"input_tokens": 25039, "output_tokens": 931, "cache_read_input_tokens": 0, "cache_creation_input_tokens": 0, "server_tool_use": {"web_fetch_requests": 1}}
```

**Follow-up: many topics.** The Message Batches API accepts the web fetch tool, so a `web_fetch` entry can go into batch requests when the topic list grows.

**Notes for later model or version changes.** Web fetch is available on every Claude model, so replacing `claude-opus-5-6` does not remove it. The tool is eligible for zero data retention (ZDR), subject to restrictions on Covered Models. That status shifts with the version: from `web_fetch_20260209` onward the tool uses dynamic filtering (Claude runs code to trim fetched content) and is not eligible for Legacy ZDR or EFS ZDR by default. Adding `"allowed_callers": ["direct"]` to the tool disables dynamic filtering. Site publishers might keep request data, including fetched URLs and request metadata, according to their own policies.